One oversized CSV upload to a data-cleaning service makes its agent eat all the memory on the shared machine, and every other customer's job slows to a crawl. The developer has been restarting the box by hand.

Claude Managed Agents (beta) supports a self-hosted pattern called sandbox-per-session. Each session runs in a fresh sandbox, and that sandbox can have its own filesystem, resource limits, and network controls, so the heavy job gets limits that apply to it alone.

There are three ways to build the pattern:

- **Helm chart on Kubernetes:** Anthropic's dispatcher starts a pod for each session on your cluster.
- **Spawn script:** the `ant` CLI calls your script, which launches a sandbox on any platform.
- **SDK poller:** your own code claims the work and launches the sandbox.